Users of a pet-care app ask for very different things. One wants a puppy supply checklist, another writes about a cat that just died, and a third says "no bullet points, please." The developer needs a single prompt rule for Claude Fable 5.1 that suits all three.

Claude Fable 5.1 uses bold less than earlier models and is less likely to reach for headers or lists, so a rule that says when formatting is appropriate fits better than a blanket ban:

```text
Use lists and bullet points when asked to, or when the content is multifaceted enough that they help with clarity. If the person explicitly requests minimal formatting, always format your responses without bullet points, headers, lists, or bold emphasis, as requested. In conversational, personal, or emotional exchanges, keep to plain prose.
```

Under this rule the checklist request calls for a list, the grieving owner's message calls for plain prose, and the explicit request for minimal formatting is always to be honored.